Firewall rules and network restrictions are the first item to inspect when troubleshooting a Claude API connection error. The check asks one question: is any rule or restriction blocking the connection to the Claude API endpoint? It matters because this type of error usually points to a problem on the user's side, potentially in the firewall, the network or a VPN.